**Questions to settle before scheduling a Managed Agents agent**

*What does a scheduled deployment do?* It lets a Claude Managed Agents agent open sessions autonomously, following a recurring cron schedule. It suits tasks with a regular rhythm, a weekly scan being one example. The Deployments API, part of the Claude API, is where you create deployments, manage them and look at past runs.

*Where is it available, and is it generally available?* It is a beta feature, enabled by the beta header `managed-agents-2026-04-01`. The Claude API, Claude Platform on AWS and Claude Models on Google Cloud (Anthropic managed) all carry it with beta status.

*Will a run begin at the exact scheduled second?* Do not depend on that. The `schedule.upcoming_runs_at` list in the deployment object gives the precise configured times. Real execution is jittered so that load is distributed. The jitter reaches up to 15 percent of the gap between runs, with a 5-second minimum and a 9-minute maximum.

*How many deployments can we create?* The ceiling is 1,000 scheduled deployments, counted for the whole organization. A design that gives each recurring job its own deployment should count its jobs against that figure. Anthropic support is the contact for a larger allowance.

*What happens to session transcripts?* They persist until you delete them, because sessions are stateful resources. The feature is not eligible for zero data retention (ZDR), apart from self-hosted Managed Agents under Legacy ZDR.